Every automated fix at a science fair project portal should leave a readable note in the change log, and the developer is about to write a second prompt just to ask Claude what it altered.

The text editor tool conversation can supply that note already. In Anthropic's example, the application returns "Successfully replaced text at exactly one location." as the result of a `str_replace` edit to `primes.py`. The next Messages API response from `claude-opus-5-6` has `stop_reason: "end_turn"` rather than `"tool_use"`. Its content is one `text` block and no additional `tool_use` block, so the application has nothing more to run.

That text opens with "I've fixed the syntax error in your primes.py file." It identifies the missing colon at line 19 of `get_primes`, shows the line before and after, and explains why Python requires the colon. The portal can store such an explanation as its log entry.